**Day one on a development laptop**

A developer setting up a laptop to call the Claude API can authenticate through the browser, and for local work this is the recommended route. The first time through, there are up to two choices. Organization comes first and applies only to people who are members of several, and workspace follows. The browser is launched by the sign-in command of the `ant` CLI:

```bash
ant auth login
```